Claude Models on Google Cloud (Google managed) applies zero data retention (ZDR) broadly once a company accepts the Platform Zero Data Retention terms. Coverage can extend to every Google Cloud project linked to that company, whether the link already existed or the company or Anthropic adds it later. Models outside the company's terms might receive ZDR too. Changing a project's data retention setting in Google Cloud might not block it. The company can't undo ZDR on this platform, and its Anthropic account team might be unable to as well.